**Q: I'm a little nervous here. If I talk through my test results with Claude using HealthEx, will that train the AI or pop up in some unrelated chat next month?**

Conversations that use the HealthEx integration, which connects Claude to your health records, are never used to train Anthropic's models. On later chats, Claude's memory feature is designed so that Claude doesn't use sensitive health data in future conversations. There's one nuance: memory still keeps your areas of concern in mind to inform your conversations. So sensitive health data isn't meant to carry forward, but your areas of concern can still shape how Claude responds.